**Two reviews on the way to a Stable MCP extension**

Security review of a Model Context Protocol (MCP) extension happens at two points in its life. The first comes when it moves into Beta, where the written proposal must cover Security Implications. The second comes when it seeks Stable status, and it is a full review again, letting Core Maintainers judge real usage, independent implementations and conformance. Each gate takes the form of an Extensions Track SEP, as required by SEP-3392, Extension Lifecycle, created on 2026-09-25.